An agent that needs permission for a tool call in Claude Managed Agents normally stops making progress: the session sits idle until the client answers. With async tools the hold is narrower, covering just that one call, so an idle is not guaranteed to arrive. The dependable signal is on the tool-use event itself (`agent.tool_use`, `agent.mcp_tool_use` or `agent.custom_tool_use`), where `evaluated_permission` equals `'ask'`. The event that answers it is `user.tool_confirmation`.